A road maintenance foreman wants his crew logging potholes this morning, and he also has a spreadsheet export of signs and drains that he wants to see on a map. GIS Cloud's Claude marketplace listing gives an example prompt for each case. For the field:

```
Create a Mobile Data Collection form for pothole inspections with severity, surface type, and photo fields, then bind it to a new layer so my crew can start collecting today.
```

For the map:

```
Import this CSV of asset locations, put it on a new layer, and color the points by condition rating.
```

The first prompt names the form's three fields and asks for it to be bound to a new layer. The second combines an import, a new layer and styling by one attribute. A Mobile Data Collection form is what field teams use to capture data.